**Everything for Claude Platform on AWS looks right in my `.zshrc`, but `ant auth status` reports some other credential as active. What's beating it?**

Something higher in the credential order is still present. Anthropic's `ant` CLI (1.42.0 or later for AWS) uses the first match, and each of these wins over the AWS settings:

- `ANTHROPIC_API_KEY`
- `ANTHROPIC_AUTH_TOKEN`
- `ANTHROPIC_PROFILE` or the `--profile` flag
- any Workload Identity Federation variable
- `ANTHROPIC_GOOGLE_CLOUD_PROJECT`, `ANTHROPIC_GOOGLE_CLOUD_WORKSPACE_ID` or `ANTHROPIC_GOOGLE_CLOUD_LOCATION`

Remove all of them, drop `--profile` from your commands, and check again. Unset the variables instead of blanking them, because an empty `ANTHROPIC_API_KEY=""` still wins its slot.

```sh
unset ANTHROPIC_API_KEY ANTHROPIC_AUTH_TOKEN ANTHROPIC_PROFILE
unset ANTHROPIC_GOOGLE_CLOUD_PROJECT ANTHROPIC_GOOGLE_CLOUD_WORKSPACE_ID ANTHROPIC_GOOGLE_CLOUD_LOCATION
ant auth status
```

Clear any federation variables the same way. You're done when the status output lists AWS as the active credential.